**How parallel requests can cost an app its freshest tokens**

Two browser tabs trigger a token renewal for the same person at nearly the same moment. The first response retires the token that both requests carried, and the second request is now sending a replaced value, which might terminate the newest tokens too. This follows from how signing in with Claude (beta) rotates `refresh_token`: each refresh issues a replacement, and no grace period keeps the earlier one usable. Run refreshes one after another.